**What lives in which organization**

A developer at an architecture firm is writing an internal inventory tool that lists everything the firm has in Claude. Her first schema has a single table layout for every organization, and she cannot decide where chats and keys should go.

Claude's two kinds of organization hold different things. A Claude Enterprise organization, used for Claude apps such as claude.ai, contains members, chats, projects, and files. A Claude Console organization, used for building with the Claude API, contains members, service accounts, Developer API keys, and workspaces. Service accounts are identities for programs, and Developer API keys are the keys that call Claude.

Her schema works better with two layouts. Chats and projects go under the Claude Enterprise organization. Keys, service accounts, and workspaces go under the Claude Console organization, with files, batches, and limits recorded inside each workspace. Members appear in both.